A quality director prefers to read the conclusion of a defect write-up first and dig into the evidence only when needed. The Claude for Manufacturing plugin lets him set this once, through an optional report-depth question in Step 5 of the `onboarding` skill: *"Do you want reports summary-first with the detail behind it, or full detail?"* His answer is stored in the plant's profile, the configuration that onboarding writes, and two skills read it: `ncr-writeup` and `root-cause-capa`. Should he defer the question, the skill tells Claude not to ask it again, and the default of full detail applies. To get summary-first reports, then, he has to give that answer rather than leave it open.